**We just adopted message threads. Can our existing "loop until the credit redeems" logic stay as it is?**

It needs changes. With fallback credit (beta on the Claude API), a refused request in a message thread returns a token that allows 1 use, unlike tokens outside threads, which can be reused for 5 minutes.

A continue request can't redeem the token. The retry has to create a thread or use none, and it must carry the whole conversation together with the `system` and `tools` that were in effect.

A loop is also unreliable here because a failure such as a timeout can use up the token without telling you. A later attempt with a spent token gets a 400 error or `expired`, and redemption is then impossible.